**If a PR Review Toolkit agent is going through files I didn't mean it to review, would saying "git diff" in my request help?**

It should, since that is one of the fixes the plugin's README gives. When an agent from the PR Review Toolkit reviews too much or looks at the wrong files, the README suggests mentioning "recent changes" or "git diff" in the request. It offers two further ways to narrow the scope: state which files the agent should focus on, or reference the pull request number or the branch. All three fixes are changes to how you word the request.